Orshot is an API for generating images, PDFs and videos automatically from templates. Its listing in the Claude marketplace describes a two-step pattern. A template is designed once, either in the Orshot studio or via Claude. After that, the same template is rendered with new data to produce on-brand images, PDFs and videos, so the design step does not have to be repeated for each new file.